What does a pipeline learn from the reply after it creates a plugin in a Claude Enterprise organization? In the Plugins API's example, `served_version_id` and `latest_version_id` match, `served_version_pinned` is `false`, and `owner` is `{"type": "organization"}`. The creator appears as an `api_actor` with an `api_key_id`. Placement and contents are reported too:

```json
{
  "marketplace_id": "marketplace_01Lp8uM5qS1yG6tV3aW4kQ7r",
  "created_by": { "type": "api_actor", "api_key_id": "apikey_01Nq9vN6rT2zH7uW4bX5mR8s" },
  "organization_installation_preference": "available",
  "organization_installation_preference_inherited": true,
  "reach": "remote"
}
```

Alongside these sits a `components` list, holding a skill and an MCP server in that example. All of it makes up the plugin object, tagged `"type": "plugin"`, that `POST /v1/organizations/plugins` returns.